A freelance developer has five minutes before a client call and wants a fast, ordered way to see why the client's Zoom Virtual Agent integration might be misbehaving. The Zoom plugin, a Claude plugin for planning, building and debugging Zoom integrations, has a short checklist for this. It sits in the partner-built folder of Anthropic's GitHub repository anthropics/knowledge-work-plugins, at `skills/virtual-agent/RUNBOOK.md`, and is titled "Virtual Agent 5-Minute Runbook".

The runbook has five parts, in this order:

1. Credentials and product access
2. Browser or WebView readiness
3. Lifecycle order
4. Native bridge (Android/iOS)
5. Drift check

She can work down the list from the license and API key to the browser settings, then to the order of SDK calls, the mobile callbacks, and finally the naming differences between docs and samples.